**How a `claude://` deep link is handled**

A `claude://` deep link passes through two stages. First, the operating system opens the URL and hands it to Claude Desktop. On macOS, Windows, and Linux alike, the system launches the app beforehand if it isn't running. Second, Claude Desktop reads the URL's path and query parameters and navigates to the matching place inside the app.

```
claude://claude.ai/new?q=Hello
```

For this link, the `new` path leads to a new chat, and the `q` query parameter supplies the text "Hello" for the prompt field.